# Worked example: extending Claude Code on version 2.1.163

A developer maintains a skill, a hook and a stdio MCP server for Claude Code, Anthropic's terminal coding tool. She upgrades to 2.1.163 and works through what changed for each piece.

She starts by taking inventory with `/plugin list`, a command new in 2.1.163 that lists installed plugins and accepts two filters:

```
/plugin list
/plugin list --enabled
/plugin list --disabled
```

Her skill's command body needs to mention a price of five dollars. Version 2.1.163 added the `\$` escape for placing a literal `$` before a digit, so she writes:

```
The budget is \$5.
```

Next comes her Stop hook, which should hand Claude a note and let the turn continue. In 2.1.163, Stop and SubagentStop hooks can return `hookSpecificOutput.additionalContext`. That field gives Claude feedback and keeps the turn going, and the result is not labeled a hook error.

Her MCP server reads `CLAUDE_CODE_SESSION_ID`. On `--resume`, stdio MCP servers now receive the same value that hooks and Bash receive, so all three agree on the session.

She also launches Claude Code with the `--tools` option and lists Grep and Glob explicitly. Her install is a native build with embedded search, where those two names were once silently ignored. Since 2.1.162, listing them provides the dedicated search tools.

Finally, she gets an answer from `/btw` that she wants to paste into her notes. The "c to copy" shortcut, added in 2.1.163, puts the raw markdown on the clipboard, so the formatting survives the paste.